**Code review: reading too much into a Send Events response (Managed Agents on Amazon Bedrock, beta)**

In this Python code, `send_events` is the application's own wrapper around `POST /anthropic/v1/sessions/{session_id}/events`, and the other helpers are also the application's own.

```python
status = send_events(session_id, [{
    "type": "user.mcp_elicitation_response",
    "mcp_elicitation_id": elicitation_id,
    "response": {"type": "decline"},
}])
if status == 200:
    mark_declined(elicitation_id)

# the session has an s3_mount resource
send_events(session_id, messages)
if not sandbox_started(session_id):
    send_events(session_id, messages)
```

**Comment 1: a 200 does not prove that the decline took effect.** An MCP elicitation is an `agent.mcp_elicitation` event awaiting an answer, and the service applies just the first answer it gets. As long as the session accepts events, a repeated answer returns 200, and so does one sent after the call has ended. `mark_declined` could therefore record an answer that was never applied.

Replace the status check with a lookup. Search the session's own event list (a child thread's list is the wrong place) for an event carrying this `mcp_elicitation_id`, which shows the applied answer. If you find none, treat the elicitation as still waiting only when its id appears in `stop_reason.event_ids` of the latest status event of a thread that is not `terminated`.

**Comment 2: remove the resend.** Because this session has an `s3_mount` resource (an `s3_object` resource behaves the same way), Send Events does not wait for the sandbox and succeeds even if the sandbox fails to start. The session keeps the messages that it accepted, so they must not be sent again.

**Comment 3: surface the real failure.** In place of the retry, read the `session.error` events. For sessions with these S3 resources they report a failed mount, a failed copy, or a `working_directory` that cannot be created. Give the handler a default branch, since they can report other causes as well.